Ahmed leads the data team at a retailer and keeps a lookup table that turns raw Claude API usage labels into friendly chart names. He filled it from whatever labels had appeared so far, and the chart broke when an unlisted one arrived.

His data comes from the legacy Messages usage report, `GET /v1/organizations/usage_report/messages`, and its label sets are fixed. The `service_tier` field and the `service_tiers[]` filter take six values: `"batch"`, `"flex"`, `"flex_discount"`, `"priority"`, `"priority_on_demand"` and `"standard"`. The `speed` field and the `speeds[]` filter take two: `"standard"` and `"fast"`.

Because `"standard"` appears in both sets, his table needs separate entries for tier and speed. It should also accept `null`, which either field holds when the report is not grouped by it. New integrations should use `GET /v1/organizations/analytics/usage`.